The team behind a language-tutoring app wants its .NET backend to move to a newer version of the Claude API. A developer has installed each minor and patch release of the `Anthropic` NuGet package as it came out, and he is puzzled that the backend still uses the same API version as before.

In the Anthropic C# SDK, the API version follows the SDK's major version, the first number in the package version. Requests go out with whichever API version was current when that major version was released, so updates inside the same major line leave it where it is. Moving to a new API version means upgrading the `Anthropic` package to a new major version.

If the tutoring app's target is API version `2026-10-21`, the first SDK release that uses it is 13.0.0. The guide "Migrating to API version 2026-10-21" explains how to carry out that upgrade.